While refactoring a data pipeline in the Claude Desktop app, an analyst notices faint gray words in the message field after some replies. When she drags in a CSV export, the words are gone. She wonders where they come from and whether they cost anything.

The gray text is a suggested next prompt, which the **Code** tab (Claude Code in Claude Desktop) can show once Claude has replied. A suggestion appears only while the prompt box is empty and has no files attached, which explains why it vanished when she added the export.

Claude Code writes each suggestion from her conversation using a short background request. That request isn't free: it counts toward her plan's usage limits or, if she pays for API use, toward her API costs.